Priya, a developer at a logistics firm, has connected her company's software to Zoom chat. Some of her posts never go out, and one formatted card fails to appear properly. She wants a short checklist before digging further.

Anthropic's knowledge-work-plugins repository on GitHub contains a partner-built Zoom plugin, a Claude plugin for planning, building and debugging Zoom integrations. Its team-chat skill includes a troubleshooting page titled "Message Issues", stored at `partner-built/zoom-plugin/skills/team-chat/troubleshooting/message-issues.md`.

The page covers exactly Priya's two problems. Under "Messages Not Sending", it says to confirm that the correct API is in use: the Team Chat API takes a user OAuth token, and the Chatbot API takes a bot token plus `robot_jid`. Under "Card Not Rendering", it advises validating the card JSON against known-good examples and rebuilding from a minimal card.